A programming instructor has turned one of his class exercises into a notebook and wants to offer it to the Claude Cookbooks. Before submitting, he asks himself what a finished contribution has to contain.

The pull request template in the GitHub repository anthropics/claude-cookbooks answers with its Cookbook Checklist. The checklist applies to new cookbooks and to significant updates of existing ones, so his new notebook falls under it. It has five items:

- The cookbook has a clear, descriptive title.
- It includes a problem statement or use case description.
- The code is well-commented and easy to follow.
- It includes expected outputs or results.
- An entry has been added to `registry.yaml`.

His draft is titled "Exercise 4" and shows no results. He therefore renames it to say what it does, describes the use case, adds the expected outputs, reviews his comments, and adds the `registry.yaml` entry before ticking the boxes.